# The building blocks of a dynamic workflow script

A dynamic workflow is a Claude Code feature in which Claude writes a JavaScript orchestration script for a task and hands it to the `Workflow` tool, whose runtime executes it in the background. All such scripts are assembled from the same small set of primitives.

**Declaring structure.** `export const meta = {name, description, phases}` states what the workflow is called and which phases it has. Later in the script, a `phase("...")` call assigns the agents that follow it to a phase. The progress UI uses these phases to group agents.

**Spawning a worker.** Each call to `agent(prompt, options)` creates one subagent. That subagent begins with a clean context, and the prompt string is all that it is shown. Through the options, the script can set a label, a phase, a model, and a JSON schema for structured output.

**Running many workers.** Two primitives handle concurrency, and they differ in how they wait:

| Primitive | Behavior |
|---|---|
| `parallel([...])` | Starts a batch of agents concurrently and holds the script until every one has finished. This wait is called a barrier. |
| `pipeline(items, stage1, stage2, ...)` | Moves each item through the stages on its own, so item A may reach stage 2 while item B remains in stage 1. |

**Connecting the steps.** Ordinary JavaScript fills the space between calls. Filtering, deduplication, merging, and loops run as code, which makes them exact and instant, and they consume no tokens.

The runtime allows up to 16 agents at a time (fewer on machines with limited CPU cores) and 1,000 agents per run. Work beyond the concurrency limit is queued until a slot opens.